**Is there anything in the Claude marketplace for someone building apps with SAP's mobile toolkit? I'm new to all this and don't know what to search for.**

Look for the SAP MDK MCP Server. MDK stands for Mobile Development Kit, and the plugin's purpose is to bring AI help to the work of building applications with that SAP kit. Its marketplace entry describes it as "AI-assisted development of SAP Mobile Development Kit (MDK) applications." You will find it among the plugins in the Claude marketplace on claude.com, at the address claude.com/marketplace/plugins/sap-mdk-mcp-server, where the listing page has an "Add to Claude" button.